Priya maintains an internal assistant for a logistics company, and the warehouse team keeps adding and changing actions on the server it talks to. Her workaround is a timer that asks the server every thirty seconds whether anything is different.

The Model Context Protocol (MCP) covers this with real-time notifications between servers and clients. A notification is a JSON-RPC 2.0 notification message, which means the sender expects no response. When a server's available tools change, because new functionality becomes available or an existing tool is modified, the server can send a tool update notification to inform connected clients.

One condition applies in protocol version `2026-07-28`: change notifications are opt-in. Priya's client has to open a long-lived `subscriptions/listen` stream and name the notification types it wants. The server then delivers the matching notifications on that stream.